The Messages API's MCP connector and the Managed Agents MCP connector both support passing trace context from the Claude API to your MCP server. The context is a W3C `traceparent` value. It is sent under either of two conditions: your request carries a `traceparent` header, or an OpenTelemetry destination (a configured OTLP endpoint) receives that request's spans.